**Keeping a Claude 4.6 workload on Amazon Bedrock when rewriting it in Rust**

A team rewriting a Bedrock service in Rust, while staying on Claude 4.6 or an earlier model, has no previous version of the official `anthropic` crate to fall back on. The adjustment happens per call instead. Code that uses the `bedrock_mantle` module appends `.header("anthropic-version", "2023-06-01")`. Otherwise the call gets `.header("anthropic-version", "bedrock-2023-05-31")`. In both cases the header name is `anthropic-version`, and only the value follows the module.